When a piece of work is owned by a whole team, colleagues need to see what has been delegated and stay informed about it. A team that uses Slack can meet this need by tagging Claude there, handing over the task openly so that nobody is left out of the loop. Anthropic offers this way of working as Claude Tag.